A newly hired regulatory affairs associate knows which class her company's device belongs to but not how risky its trial is likely to be considered. She also wonders whether safety results from a similar existing product can support the protocol.

Both questions are addressed by the clinical-trial-protocol skill in Anthropic's anthropics/healthcare repository, in its guidance for protocol Section 10.6. Device studies are either Significant Risk (SR) or Non-Significant Risk (NSR). Class III devices are usually SR and require premarket approval (PMA). Class II devices may be SR or NSR, so for them the class alone does not settle the category. Class I devices are usually exempt unless they are SR. For a device on the 510(k) pathway, the protocol leverages safety data from the predicate device and justifies a similar safety profile. The skill's protocols are preliminary and do not constitute an FDA determination.